**Cross-Origin Isolation headers for SharedArrayBuffer**

Cross-Origin Isolation headers are what a server must send to enable SharedArrayBuffer for Zoom Web SDKs, according to the HD Video Resolution guide in the partner-built Zoom plugin (Anthropic's knowledge-work-plugins repository). The two headers are `Cross-Origin-Opener-Policy: same-origin` and `Cross-Origin-Embedder-Policy: require-corp`. The guide shows how to set them in Express.js middleware and in Nginx.

```javascript
app.use((req, res, next) => {
  res.setHeader('Cross-Origin-Opener-Policy', 'same-origin');
  res.setHeader('Cross-Origin-Embedder-Policy', 'require-corp');
  next();
});
```

```nginx
add_header Cross-Origin-Opener-Policy same-origin;
add_header Cross-Origin-Embedder-Policy require-corp;
```